`GET https://api.zoom.us/v2/users/me/token?type=zak&ttl=7200` is the Zoom REST API call that generates a ZAK token (Zoom Access Key). It is authorized with an OAuth access token in a Bearer header and requires the scope `user:read:zak`. The JSON response delivers the ZAK in a field called `token`, as the Zoom plugin for Claude shows.

```bash
curl -X GET "https://api.zoom.us/v2/users/me/token?type=zak&ttl=7200" \
  -H "Authorization: Bearer {access_token}"
```

```json
{
  "token": "eyJ0eXAiOiJKV1QiLCJhbGciOiJIUzI1NiJ9..."
}
```